Orchestrator and workers are the two roles in one of Claude Platform's common multimodel patterns, where a multimodel pattern pairs a frontier model with a lower-cost one. The orchestrator delegates, and what it delegates is bulk work. The workers that receive it are lower-cost models, which helps keep most tokens billed at the lower rate. The pattern fits a Claude application in which a large amount of work can be handed off.